**Q: I disabled a claude.ai plugin in Claude Code last month, and now it's back. Trying to disable it again gives an error. Did my settings get wiped?**

More likely your organization now requires that plugin. A plugin marked as required on claude.ai loads in Claude Code even if you disabled it earlier. To confirm, run `claude plugin list` and look for the label `required by your org` on the plugin. For such a plugin, `claude plugin disable` refuses with this message:

```
Plugin "<name>@synced" is required by your organization and can't be disabled here. Contact your admin to change it.
```

Here `<name>@synced` is the id that Claude Code gives a plugin synced from claude.ai. Changing the requirement goes through your admin.